After a small tweak to how a game studio's bug triage agent delegates work, several settings that nobody touched have gone back to their initial values. The developer expected a partial edit to leave them alone, as it had on another agent.

The difference is the block's type. In Claude Managed Agents (beta), the `multiagent` block configures how an agent hands work to other agents. Merging happens only when the stored block and the update both use `multiagent_20261001`. If either side uses the `coordinator` type, the update replaces the stored block as a whole, and every setting that the update omits takes its default.

One side is enough to trigger replacement, so it also applies when switching to or from `coordinator`. For the triage agent, the fix is to send the complete block, including each non-default setting that the studio wants to keep.